**Code review: tallying a Claude survey CSV export in Python**

Context: surveys are in beta on Claude Enterprise plans (organizations with customer-managed encryption keys, or CMEK, can't use them during the beta). An analyst exported a survey as CSV from Analytics > Surveys and wrote a helper to count answers to a multi-select question. The `column` argument is that question's header, copied from the file.

```python
import csv
from collections import Counter

def tally(path, column):
    counts = Counter()
    with open(path, newline="") as f:
        for row in csv.DictReader(f):
            for choice in row[column].split(","):
                counts[choice.strip()] += 1
    return counts
```

**Comment 1: wrong separator.** The export separates multi-select answers with semicolons. Splitting on commas leaves combined selections uncounted as individual choices. The loop should be:

```python
for choice in row[column].split(";"):
    if choice.strip():
        counts[choice.strip()] += 1
```

**Comment 2: the row model is right.** The file has one row per response and one column per question, so iterating over rows and reading a single column is correct.

**Comment 3: the file identifies respondents.** Alongside the answers, each row includes the submission time, the user's email, their group, and the surface where they responded. The survey card tells users that their answers go to the organization's admins, not to Anthropic.

**Comment 4: you may not need this script.** Opening the survey already shows bar charts for multi-select questions, total responses, response rate, the Cowork versus chat split, and a written-response feed that filters by group.